The **Enterprise Frontier Safeguards** card in the Verification Portal (portal.anthropic.com) signals where your company stands in the application process for this Claude Platform beta, which only eligible organizations can get. **Apply** on the card means your next step is to submit an application. **View** means the company has applied already, so what remains is to wait for the decision.